Collecting a full result from Claude Platform's beta Usage and Cost Analytics API with curl means looping. Read `has_more` in each response, and as long as it is true, resend the identical parameters together with `page=<next_page>`. Page size is measured in rows: 20 unless you change it, 1,000 at most. A `/cost` page can hold more rows than that setting, since rows added by a `cost_type` or `token_type` split are exempt. The parameter controlling the size is `limit`.